**Do raw HTTP calls need a special request object?**

*I already build a `MessageCreateParams` for my Claude API calls in C#. If I want the HTTP response too, do I rewrite the request in some lower-level form?*

Your request object carries over unchanged. The Anthropic C# SDK exposes the HTTP response through `WithRawResponse`, which you write between the client and the service, so the chain reads `client.WithRawResponse.Messages.Create`. The argument is an ordinary `MessageCreateParams` with `Model`, `MaxTokens` and `Messages`. Declare the result with `using var`:

```csharp
using Anthropic;
using Anthropic.Models.Messages;

AnthropicClient client = new();

using var response = await client.WithRawResponse.Messages.Create(new MessageCreateParams
{
    Model = "claude-opus-5-6",
    MaxTokens = 1024,
    Messages = [new UserMessageParam { Content = "Name three prime numbers." }],
});
```

The `response` variable holds the raw HTTP response, and `await response.Deserialize()` returns the usual `Message` from it.